A `screenshot` call from the Claude API computer use toolset (`computer_toolset_20260801`) is answered with an image encoded as base64 PNG or JPEG. Relevant metadata, such as a timestamp or the display state, should accompany it, and compressing large screenshots can improve performance. In Python, a PNG result looks like this, where `png_base64` holds the encoded capture:

```python
[
    {
        "type": "image",
        "source": {
            "type": "base64",
            "media_type": "image/png",
            "data": png_base64,
        },
    }
]
```